**Q: I already know how I feel about AI in my music. Does the opening lesson of "AI Fluency for Creative Work" give someone with a settled opinion anything to think about?**

It asks you to look at where that opinion came from. The reflection in the first lesson of the Claude Academy course "AI Fluency for Creative Work" poses one question: "Where did your current stance on AI come from: analysis, experience, or the surrounding discourse?" A firm view can have any of those three origins. The question fits the course's broader position that both "no AI" and "AI integration" are legitimate outcomes, provided that the outcome is the result of analysis rather than a default.